The `lead-triage` skill in Anthropic's Small Business plugin filters HubSpot for contacts with `lifecyclestage` set to `Lead` or `MQL` and `hs_lead_status` other than `Unqualified`. It spells out what Claude should do if zero leads match that filter: explain why, and offer to check what lifecycle stages are in use. The instruction ends with a prohibition: "do not fabricate a list."